# Review: firewall change for Claude Desktop

**Proposed allowlist, written to keep wildcards to a minimum:**

```text
anthropic.com
api.anthropic.com
s-cdn.anthropic.com
assets-proxy.anthropic.com
claude.ai
a.claude.ai
assets.claude.ai
downloads.claude.ai
claude.com
platform.claude.com
sso.claude.com
```

**Comment 1: four wildcards have to stay.** These eleven named hosts match the reduced-wildcard list for Claude Desktop, but the list is incomplete without its wildcard entries. Certain subdomains are generated dynamically, so they can't be written out one by one. Please add:

```text
*.livepreview.claude.ai
*.livepreview.claude.app
*.claudeusercontent.com
*.claudemcpcontent.com
```

**Comment 2: the browser checks are missing.** Whether you use this shorter list or the broader wildcard one, three third-party entries are also required:

```text
hcaptcha.com
*.hcaptcha.com
challenges.cloudflare.com
```

The first two serve the hCaptcha check at sign-in. Without them, people can be turned away with "couldn't verify your browser". The third serves Cloudflare checks that claude.ai can display ahead of a page load, including on the sign-in page, and a blocked host means the check never finishes. Note too that artifacts can load fonts and JavaScript libraries from third-party hosts, none of which appear in this change.

**Comment 3: check the egress for the bridge.** Our organization has IP allowlisting enabled for Claude, so opening the firewall is only half of the work for `bridge.claudeusercontent.com`. Anthropic compares the address that a connection to this host arrives from with our IP allowlist. Should the proxy send that traffic out from an address that isn't listed, Claude in Chrome and other features that connect through the bridge stop working, while the rest of Claude Desktop carries on normally. Please confirm which egress address the proxy uses for this host before merging.